Aikido Security, the security scanning plugin for Claude Code, has two requirements. The first is Node.js at version 18 or later. The second is an Aikido API key, which the user obtains from app.aikido.dev and supplies to the plugin with the `/aikido:setup` command after installing.